Before tuning anything, a developer on Claude Platform can check for a real symptom. Is Claude reasoning at length where it isn't needed? Did a question that deserved care get a quick, shallow reply? Does the conversation have only a few hard turns? Does the model skip thinking unless the request asks for it? Any of these is a reason to adjust adaptive thinking. Otherwise the default stands: Claude thinks to the extent that the request and the model's default effort call for, until the developer's own tests reveal too much or too little.